**What XML tags do for Claude's reading of a prompt**

XML tags, which are opening and closing markers with descriptive names, support Claude's reading of a prompt in two ways. First, they work as clear delimiters that help Claude parse different content types. Second, they improve Claude's ability to understand how the different parts of the prompt relate to each other. In a debugging request, for example, `<my_code>` and `<docs>` divide code from documentation, and they also show that one block is the thing to fix while the other is reference material.